**There is already an `upstream` block: edit it**

While preparing a new route on a Claude Enterprise MCP tunnel, you may find an `upstream` key left from an earlier server. Reuse that key, and leave in place the values that existing servers need, because one set of settings applies to every route. A dotted name such as `upstream.tls.ca_file` means `ca_file` inside `tls` inside `upstream`. This shared configuration is the proxy settings, found in `config/mcp-proxy.yaml` for Docker Compose and under `gateway.config` for chart values.